**What can and cannot be hidden from a co-browsing agent**

Links and `<img>` elements cannot be masked from an agent viewing a customer's page, while select elements, form inputs and text nodes can. That split defines the masking limits of privacy masking in the Zoom Cobrowse SDK, the feature configured with the `piiMask` setting. The Zoom plugin's `zoom-cobrowse-sdk` skill, kept in the anthropics/knowledge-work-plugins repository, includes these limits among the SDK's known limitations.